# Planning note: what one scientist expects from AI Fluency for Scientists

A cell biologist preparing to take Claude Academy's AI Fluency for Scientists course (beta) might sort its content into a decision to make first, abilities to practice and tools to keep.

**Decide first.** The course places planning ahead of any handover of work. Before an AI receives her research, she develops a plan for how she will collaborate with it. She also sets rules for what data she feels comfortable sharing.

**Practice next.** Three abilities are promised by the end of the course. She will be able to get help with the analysis of sensitive data while keeping the data unshared. She will learn to ask for checkable answers, where the code, assumptions and sources are visible. She will also be able to delegate a whole workflow and test whether its output deserves trust.

**Keep afterward.** Three things she builds are each matched to a recurring problem:

- *Repeating the same background.* She builds a workspace where Claude already knows her research, so she can stop explaining it.
- *Keeping up with the literature.* She builds an agent that finds new papers in her field and reports to her every week.
- *Judging new models.* She builds a benchmark of five tasks that shows whether a new model is better at her work.

The ability to hand off and test a workflow is paired with the weekly agent in the course's lessons on working agentically. Most lessons are hands-on exercises in Claude lasting 2 to 7 minutes, so she can work through them in short sittings.